# Questions and Answers: The "Introduction to Model Context Protocol" Course

**What is it?**
"Introduction to Model Context Protocol" is a Claude Academy course that teaches how to build Model Context Protocol (MCP) servers and clients from scratch with the Python SDK. It takes 1 hour and has 1 quiz.

**Who should take it?**
The intended audience is engineers who want to integrate Claude with external tools and services without writing large amounts of boilerplate integration code.

**What do I need beforehand?**
There are four prerequisites: basic Python programming experience, an understanding of async/await patterns, familiarity with API concepts, and an Anthropic API key.

**Why is an API key on that list?**
The Anthropic API key is for the chat application that you run in the later lessons.

**Will I build something?**
Yes. The course includes a hands-on project in which you implement a document management system using MCP, with tools for reading and editing documents.

**How is the course organized?**
It has three parts. "Introduction" (2 lessons) explains MCP's architecture and why it exists. "Hands-on with MCP servers" (2 lessons) has you build a first server with tools and test it with the built-in inspector. "Connecting with MCP clients" (5 lessons) covers the client side, resources, prompts, and the complete application flow.

**Does it go beyond the basics of servers and clients?**
It also examines practical integration patterns, including autocomplete functionality and context injection for AI conversations.